"The market is large and growing rapidly" is an example of what not to write in a competitive deck. The preferred form states a dollar size, the year, a CAGR (compound annual growth rate) and where the figure came from. This contrast appears in the market context step, Step 1, of the competitive-analysis skill that Anthropic keeps in anthropics/financial-services, where Claude is asked to cover the market's size, growth, drivers and headwinds with sources attached.